Reading the role policies and deploying them call for two different files when a Claude Platform customer holds its own Amazon S3 bucket for Enterprise Frontier Safeguards (EFS). For reading, Anthropic publishes the seven-role CloudFormation template with each role's policy written out in full, for review only. A customer who wants the bucket and roles created should not run that published text. Deployment uses only the setup file supplied through the dialog box named **Connect storage**.